**`agent.multiagent` in a Managed Agents session object**

`agent.multiagent` is the resolved multiagent orchestration configuration in the session object returned by `POST /v1/sessions` in the beta Claude API. It is null when the agent is single-threaded. With `type: "coordinator"`, its `agents` array holds the full agent definitions that the coordinator may spawn as session threads, plus any `advisor` entries, each naming a model the primary thread may consult mid-turn. With `type: "multiagent_20261001"`, it has three members: `advisor`, `subagents` and `workflows`.